**A small upload that fails because storage is full**

Even a 2 MB file can be refused by the Files API if the organization already holds its 1 TB total. That case comes back as a 400, named "storage limit exceeded". Handle it separately from an oversized file: a 600 MB upload is over the 500 MB maximum for each file no matter how much storage remains, and it returns a 413, named "file too large".